**Choosing a tool use example by task**

For a support chatbot that looks up customers and manages orders, the Claude Cookbook offers "Creating a customer service agent with client-side tools". Validated, type-safe tools are the subject of "Note-saving tool with Pydantic and Anthropic tool use". Arithmetic is covered by "Using a calculator tool with Claude", while computational queries are covered by "Using the Wolfram Alpha LLM API as a tool with Claude". All four recipes are by Alex Albert and date from April 2024.